**Q: A colleague told me the memory tool and programmatic tool calling went generally available on the Claude Platform in February 2026. True?**

A: Your colleague is right. On February 17, 2026, Anthropic graduated five tools to general availability on the Claude Platform: code execution, memory, programmatic tool calling, tool search and tool use examples. The stated aim was to help agents perform better across token-intensive tasks. The change came in the same announcement as the new web search and web fetch tools with dynamic filtering, which let Claude Sonnet 4.6 and Opus 4.6 filter search results with code before they reach the context window.